A payments-analytics company writes its backend in Go, with a few Java services. It wants to attach each merchant's own bucket from code, and an engineer can't tell how to spell the field that says which merchant owns it.

For Enterprise Frontier Safeguards (EFS), in beta on Claude Platform, the Admin API call is `POST /v1/organizations/external_storage`, with the customer's user profile ID in `user_profile_id`. The name differs by SDK:

| SDK | Profile field | Provider field |
|---|---|---|
| Python | `user_profile_id` | `provider_config` |
| Java | `userProfileId` | `providerConfig` |
| PHP | `userProfileID` | `providerConfig` |
| C#, Go | `UserProfileID` | `ProviderConfig` |

An Amazon S3 bucket takes the `aws` provider configuration. For a merchant on Google Cloud Storage, the engineer sends the same request and replaces that configuration with the `gcp` one.